An IT administrator at a publishing house keeps a spreadsheet of when each colleague last used Claude, and she fills it in by asking people in the hallway. Her organization is on a Claude Enterprise plan, so the Claude API's List User Activity endpoint (`GET /v1/organizations/analytics/users`) can replace the spreadsheet. It needs an API key with the `read:analytics` scope.

Each row can carry `last_activity_date`, an optional string or null in YYYY-MM-DD format. It is the most recent UTC day on which that user had any counted activity within the window she requested, so it describes that window only. If she finds no such field in the response, the documented cause is a setting: `last_activity_date` is omitted while last-activity reporting is not enabled for the organization. Her script should therefore handle rows where the key is absent.